An offered page, in the Claude for Manufacturing plugin, is a command-center page produced as an artifact in the conversation. The user opens it, reads it, and saves or forwards it; the plugin does not place it anywhere. It is written as a replacement for the last one, with the same sections in the same order, so the change can be read at a glance. Sales and Supply Chain use offered pages. Operations and Quality use one whenever their dashboard could not be published in that run.